**Questions and answers: template preparation and number formats in Anthropic's lbo-model skill**

*What is the skill for?*
It belongs to the model-builder agent plugin in Anthropic's financial-services GitHub repository and instructs Claude on completing leveraged buyout (LBO) model templates in Excel.

*When may Claude begin entering formulas?*
Only after it understands the template. Beforehand it is to examine the structure, confirm key assumptions, and put a question to the user if the structure, calculation methods or requirements are ambiguous.

*What does the template analysis cover?*
There are six steps. Claude maps where sections live and which feed into others, works out the timeline, separates input cells from formula cells, reads the row labels carefully, looks for existing formulas, and notes conventions specific to the template. Those conventions include sign conventions, subtotal structures and separate tabs for different components.

*What counts as understanding the timeline?*
It means knowing which columns represent which periods, whether there is a "Closing" or "Pro Forma" column, and where the projection period starts.

*Why do row labels get their own step?*
The labels say exactly what calculation is expected, so the instruction is to read them and not assume.

*How is currency formatted?*
Either `$#,##0;($#,##0);"-"` or `$#,##0.0` is used, depending on the template.

*How many decimals do percentages and multiples show?*
Both show one. Percentages use `0.0%` and multiples use `0.0"x"`.

*Does MOIC use the same format as other multiples?*
No. MOIC (total proceeds divided by total investment) and detailed ratios use `0.00"x"`, with two decimals for precision.

*Is there an alignment rule?*
All numeric cells are right-aligned.